Inserts started failing in a construction firm's data warehouse because the column holding the owning organization of each Claude event was declared mandatory. The failing rows were sign-outs, and they arrived with that value empty.

Those rows are valid. In an Activity object from the Compliance API Activity Feed, `organization_id` is a string or `null`, and it follows three rules:

1. Normally it names the organization where the activity occurred.
2. It is `null` when the event is not tied to an organization. Activities that belong to a member's account, such as `user_logged_out`, are an example.
3. On a copy of an activity, which the feed records for a linked organization, it names the organization that received the copy.

The companion field `organization_uuid` is scoped the same way and carries the value as a UUID. Both warehouse columns need to accept nulls.